**Can I route Claude Managed Agents events by splitting the type string on the dot?**

For persisted events, yes. Their type strings in Claude Managed Agents (beta) follow the convention `{domain}.{action}`. The part before the dot is a domain such as `user`, `agent`, `session` or `workflow_run`, and the rest names the action, as in `user.message`, `agent.tool_use`, `session.updated` and `workflow_run.created`.

Two details affect a router built this way. Event deltas, which exist only on the stream, are the exception to the naming pattern, so give them a separate path. The `workflow_run.*` events are conditional: they arrive on the session's stream when the session's agent has dynamic workflows turned on.